Activity Feed coverage in the Compliance API stops short of the life cycle of scheduled tasks. Three user actions go unrecorded there: creating a task, editing a task, and deleting a task. A Claude Enterprise organization therefore cannot use the feed to learn when a Cowork scheduled task was added, when it was changed, or when it was removed. Cloud runs of Cowork scheduled tasks are a separate matter and are returned by the remote session list for as long as their sessions exist.